An audio mastering studio processes tracks on its own hardware through a TypeScript worker installed some time ago. The owner wants the agent to chat with musicians during long renders and asks how many tracks can be processed at once.

Async tools in Claude Managed Agents (beta) cover the first wish: the agent keeps working and responds to messages while its tool calls run. One step comes before enabling them. Anyone who serves calls with `EnvironmentWorker` or the session tool runner updates to the latest version first. The number of calls that run at the same time is tied to an option on these two, `max_concurrent_calls`, which TypeScript spells `maxConcurrentCalls` and Go spells `MaxConcurrentCalls`. After updating, the studio creates sessions with `async_tools` set to `{"type": "enabled"}`, using an agent whose model supports async tools.